**I assumed my RAG app has to split up and embed all my documents every time someone asks Claude a question. Is that right?**

No. In a retrieval-augmented generation (RAG) pipeline, three steps are preprocessing that you do ahead of time: chunking the source text, generating an embedding (a numerical representation) for each chunk, and storing those embeddings in a vector database. Once that is finished, the pipeline pauses and waits for a user.

The remaining work runs only after a query is submitted. At that point you embed the user's question, search the vector database for the most similar stored embeddings, put the matching chunks into a prompt with the question, and send that prompt to Claude. The text that gets embedded at question time is the query itself, since the document chunks are already in the database.